Katana Cloud Inventory is inventory management software for product businesses. It has a listing in the plugins section of the Claude marketplace, under the line "Run inventory, orders and production in Katana from Claude." The listing describes bringing Katana into Claude so that a user can run stock, orders and production on live data, without switching apps.